**I vetted a customer and they look eligible for ZDR, but Anthropic said our customers apply directly. Does my check count?**

*We run Claude on Amazon Bedrock.*

Your check doesn't make them eligible. Once Anthropic has told you that your customers ("end customers") apply to Anthropic directly for zero data retention (ZDR), you follow the process called "Let end customers apply for zero data retention" instead of the standard one.

On Amazon Bedrock, such end customers become eligible only after Anthropic approves them. Your job changes accordingly: rather than checking eligibility yourself, send each end customer an enrollment link and then check for approval. Until Anthropic approves this customer, they aren't eligible.